**Q: To ship an update from CI, do I upload the plugin again as if it were new? This is for the Claude Enterprise Plugins API.**

No, an existing plugin takes updates through its versions resource. Send the new release to `POST /v1/organizations/plugins/{plugin_id}/versions`, using an Enterprise Admin API key with the `write:plugins` scope.

Three `GET` endpoints, which accept `read:plugins`, let you inspect what is stored:

```
GET /v1/organizations/plugins/{plugin_id}/versions
GET /v1/organizations/plugins/{plugin_id}/versions/{version}
GET /v1/organizations/plugins/{plugin_id}/versions/{version}/content
```

The first returns the plugin's version history, the second looks up one version, and the third downloads that version's files, for example so a teammate can review what CI published. Choosing which version members are served is a separate call, `POST /v1/organizations/plugins/{plugin_id}`.